**Quick way to see which outside systems the Product Counsel plugin can use on my setup?**

Run the cold-start interview command with the `--check-integrations` flag:

```
/product-legal:cold-start-interview --check-integrations
```

It shows which external integrations are available in your environment. The check is useful because the Product Counsel plugin (`product-legal`, part of Anthropic's `anthropics/claude-for-legal` repository) has features that reference document management, launch trackers, eDiscovery, case management and regulatory feeds without bundling them. Where your environment has an MCP server for one of those, the relevant features use it. Where it has none, expect file upload and manual workflows instead.